The system prompt and the user turn take over several jobs of assistant prefill on Claude Haiku 5.5, which rejects a prefill (a closing assistant turn in `messages` for the model to continue) with a 400 error. A prefill that suppressed a preamble becomes a system prompt request for a direct answer. Context reminders go in the user turn. So do continuations, with wording such as:

```text
Your previous response was interrupted and ended with `[previous_response]`. Continue from where you left off.
```